**The limit of chat and the case for handing off workflows**

Time savings from a chat stop when you step away, because each move needs your direction. The alternative is to pass an entire workflow to the AI and then check whether its output deserves trust. Claude Academy's AI Fluency for Scientists (beta) calls this working agentically and teaches both the handoff and the checking under the title "Learn to work agentically."